**Q: How can Claude know that an Agent Skill exists if it hasn't read the Skill yet? That sounds circular to me.**

Agent Skills in the Claude API handle this with progressive disclosure, which means a Skill's content is loaded in levels. At the first level, Claude loads just the metadata of each Skill at startup: its name and description. That is enough to determine which Skills are available, and the full instructions stay unloaded at this point. The Skills API returns this same metadata when you list Skills.

Full instructions arrive at the second level. For example, in a `claude-opus-5-6` request that enables the `pptx` Skill and asks for a presentation, Claude matches the task to the PowerPoint Skill and loads its complete instructions then.